Every session, a sales director types the same preamble: who he is, what his team sells, and that he wants short bullet points in a direct tone. He would rather say it once.

Claude Cowork's global instructions are standing instructions that apply to every Claude Cowork session. They are meant for a preferred tone, an output format, or background on one's role and team, which covers his whole preamble. To set them:

1. Go to Settings > Claude Cowork in the Claude desktop app.
2. Click "Edit" next to Global instructions.
3. Type the instructions and save.

Because they apply to every session, they suit preferences that stay constant. Project-specific context has its own place in folder instructions, which live in the Customize panel in Claude desktop.